**Options after an Anthropic profile login expires in Claude Code**

Re-authenticating the profile is the remedy that Claude Code names whenever an Anthropic profile login has expired. Depending on the wording shown, the user may also be offered `/login`, either to sign in again or to continue with a claude.ai account in place of the profile. An example with both choices is `Anthropic profile login expired · Run /login to use your claude.ai account instead, or re-authenticate the profile`. Every variant is an authentication error.